An events company reaches Claude through Microsoft Foundry and wants to generate formatted PDF schedules for conferences. The developer is about to hand-write a layout service and first checks whether a ready-made document capability exists there.

Agent Skills fit. They are packages of instructions, metadata and optional resources that Claude uses when relevant, and the pre-built Skills include PDF (`pdf`) for formatted documents and reports. On Microsoft Foundry, Agent Skills are available through the Messages API for all models, on one condition: the deployment must be a Hosted on Anthropic deployment. The developer should confirm the deployment type before building. Each Messages API request then lists the Skill's `type` and `skill_id` in `container.skills` and includes the code execution tool, whose container the Skill runs in.